The finance lead at a small furniture importer has connected NetSuite and is surprised to be asked when the company's year ends, although nobody asked about country or currency. The currency and locale rule in Anthropic's Small Business plugin explains the difference. Skills are told to read locale details from a live ledger connector first, and for NetSuite the call is `ns_getSubsidiaries`. According to the rule, the subsidiary record carries the country and the base currency.

The financial year end comes from somewhere else in NetSuite, the accounting-period setup. The rule tells a skill to ask for it if the connector does not expose it. The finance lead answers with a day and month, such as 31 March, which is the form the `Financial year end` field of the `## Business context` block takes.